The `skills.create` method on the Anthropic Python SDK client uploads a custom skill, a directory with a `SKILL.md` file, for use in Claude Managed Agents (beta). Here it receives the contents of `example_skill` through `files_from_dir`, and the returned object exposes `id` and `latest_version_id`.

```python
import anthropic
from anthropic.lib import files_from_dir

client = anthropic.Anthropic()

skill = client.skills.create(files=files_from_dir("example_skill"))

print(skill.id)
print(skill.latest_version_id)
```

The first value printed is the `skill_*` ID used to attach the skill to an agent.